**Q: We restrict folders with `allowedWorkspaceFolders`. What happens to file access in an SSH remote session when the user's Claude Desktop goes offline?**

With `allowedWorkspaceFolders` set, Claude Desktop has to check each file operation before it happens. While the app is disconnected, a file read, search, or edit waits up to 10 minutes for that check and then fails.

The exception is when the Claude Code engine on the SSH host checks the path itself. That is possible on a Linux or macOS host with an engine started by Claude Desktop 6.6395.0 or later. If a task relies on file calls that would otherwise wait or fail, have the user keep the device awake and connected.